Using a Google Cloud KMS key that you own on Claude Models on Google Cloud (Anthropic managed) begins with a conversation rather than with the Claude Console. Your Anthropic account representative first enables the feature for the organization created during setup. After that, you open the Claude Console and work through creating, adding, verifying, and attaching the key. The instructions are in "Set up CMEK with Google Cloud KMS", where the **Claude Platform** tab covers the Console work. This feature is named customer-managed encryption keys, or CMEK.